**Spotting seat assignments and seat removals**

Giving a seat to a member who had none, moving a member to another seat tier, and taking a seat away all fall under one activity type in Anthropic's Compliance API. To recognize a removal, check whether `current_seat_tier` is null. To recognize a member who held no seat beforehand, check whether `previous_seat_tier` is null. The type that carries these fields is `claude_user_seat_tier_updated`.